**`additionalDirectories` and `cwd` options**

`additionalDirectories` (`string[]`, default `[]`) lists extra directories that Claude can access in a TypeScript Agent SDK `query()` call, and `cwd` (default `process.cwd()`) sets the current working directory. The SDK hands each `additionalDirectories` entry to Claude Code as `--add-dir`. As a result, when the `project` setting source is in use, Claude Code also loads the skills, commands and subagents of each added directory.

```typescript
options: {
  cwd: "/path/to/project",
  additionalDirectories: ["/path/to/shared-lib"],
}
```